**Questions and answers on Anthropic's changelog entry for the Files and Skills APIs**

**Which entry is this?**
It is the claude.com changelog entry headed "Files API, Skills API, and Enterprise user management are now out of beta."

**Under which account types does it appear?**
Anthropic listed it under two account types: Enterprise and API.

**What does the illustration show?**
The entry is accompanied by a Python diff, which displays code lines before and after an edit. The edit moves calls to the Files API and the Skills API off `client.beta`, matching the news that these two APIs have left beta.

**Does every file in the Files API now expire?**
Anthropic describes the expiration as optional. It is something files gained when the Files API became stable, and a developer chooses whether to use it.

**What happens once a file's expiration has passed?**
The file's content can't be retrieved through the API after that point. Consider a developer who gives a file an expiration and whose application asks for that file's content later: if the request comes after the expiration, the API won't return the content.

**What should a developer weigh before using an expiration?**
The question to settle is how long the application needs to fetch the file's content through the Files API. An expiration that falls earlier than the application's last needed retrieval would leave that content out of reach through the API.